Ten seconds into a twenty-minute load test, a performance agent on `claude-opus-5-6` tells the team that the site passed. The developer had pasted the early output, "0 errors, 200 OK" plus the tested server's response text, into the tool's first reply.

With async tools on the Claude Messages API, that first reply is a running result: a `tool_result` with `status: "running"`. Content that reads like a final outcome can lead Claude to treat the call as finished. Keep the first running result short, say that the work is still running, and leave out text from sources the application doesn't control, such as the server's responses.

```json
{ "type": "tool_result", "tool_use_id": "toolu_01", "status": "running", "content": "Load test lt-5 is still running." }
```

The measurements go in late results, which are further `tool_result` blocks carrying the same `tool_use_id`.